**`result.type` in Message Batch results**

The `type` field inside a Claude API Message Batch `result` takes one of four values, each tied to its own object:

- `"succeeded"`: `MessageBatchSucceededResult`
- `"errored"`: `MessageBatchErroredResult`
- `"canceled"`: `MessageBatchCanceledResult`
- `"expired"`: `MessageBatchExpiredResult`

Code that reads the `.jsonl` results file can branch on this value to learn which object a given line holds.